Per-request fallback is the recommended way to configure refusal handling on the Claude API: the fallback is set on the request itself. Fallback here means passing a request that a safety classifier declined to another model. The alternative, a shared flag or a cached setting, can drift. When it does, a request can go out uncovered, and no error reports the missing fallback.